When several agents translate one codebase into a new language, any question that two of them could answer differently needs one written answer. Anthropic's Claude Code Migration Kit puts those answers in a single document that implementers, reviewers and fixers all read in full before they work on code. That document is the Translation Rulebook, written for one source-and-target language pair, and its template ships as `templates/RULEBOOK.md` in the repository anthropics/code-migration-kit-with-claude-code.